A language-tutoring app holds long chats through the Claude Messages API. Its developer has written bookkeeping code that decides, turn by turn, how much of the growing history should be marked for reuse, and the code keeps breaking.

Automatic prompt caching is the recommended start for multi-turn conversations. A single top-level field, `cache_control={"type": "ephemeral"}` in the Python SDK, makes the system place the cache breakpoint (the point up to which the prompt is cached) on the last cacheable block and advance it as the chat grows. The bookkeeping code can go.

Suppose the app later has sections that change on different schedules, such as permanent teaching rules and a lesson plan replaced weekly. That calls for explicit block-level breakpoints: `cache_control` placed directly on individual content blocks, which separates the prompt into distinct cacheable prefix sections.